**`kill` order for Claude Code and the `server` helper**

`kill` ends Claude Desktop's processes when you remove its programs for one user from a Linux or macOS remote machine, and the order matters. Run it first with the PID of each Claude Code process. Then rerun the listing command until no Claude Code process is in the output:

```bash
pgrep -fl "$HOME/.claude/remote/"
```

After that, run `kill` with the PID of each `server` process, which is Desktop's helper. Ending a `server` process first can leave a command that Claude Code is running still running.